**Troubleshooting: an MCP client stops at a 401 response with no metadata pointer**

*Symptom.* A Model Context Protocol (MCP) client sends a request without a token and gets HTTP 401 Unauthorized. The response has no `WWW-Authenticate` header, or the header has no `resource_metadata` parameter, and the client gives up without finding an authorization server.

*Likely cause.* The client treats the header as its only way to find protected resource metadata, the information that points from an MCP server to its authorization server. SEP-985, an MCP proposal created on 2025-07-16, changed that assumption. Under its design, a server for which sending `WWW-Authenticate` is infeasible does not have to send it. Servers were still encouraged to do so, since the header keeps clients simpler and leaves room for future extensions, but a client cannot count on receiving it.

*Fix.* Add the fallback that SEP-985 introduced. Keep reading the header first and use `resource_metadata` when it is present. Otherwise, send this request to the MCP server:

```
GET /.well-known/oauth-protected-resource
```

MCP had defined this `.well-known` path as a MUST-support location before SEP-985, so the probe targets an established location and not a new one. If the probe finds no metadata, the accepted flow has the client abort or use pre-configured values.

*Clients that already probe.* SEP-985 stated that clients with existing support for metadata probing benefit from improved interoperability. The symptom above belongs to clients that lack that logic.

*Caution.* SEP-985 has Final status and records the design as accepted, without later protocol changes. Confirm the authoritative requirements in the current MCP specification and its changelog.